**Exercise: write the smallest action list for a prompt-testing script**

*Setting.* A script runs against Claude Platform on AWS, where AWS IAM authorizes each API route through an action prefixed `aws-external-anthropic:`. It performs these calls in order:

```text
1. GET    /v1/models/{id}
2. POST   /v1/files
3. GET    /v1/skills/{id}/versions
4. POST   /v1/skills/{id}/versions
5. POST   /v1/messages/count_tokens
6. POST   /v1/messages
7. DELETE /v1/skills/{id}/versions/{version}
8. GET    /v1/files
9. DELETE /v1/files/{id}
```

*Task.* Name the actions required, and name related actions that can be omitted.

*Solution.* Call 1 looks up a single model and needs `GetModel`. `ListModels` would matter only for `GET /v1/models`. The file calls use three actions: `CreateFile` for the upload in call 2, `ListFiles` for call 8 and `DeleteFile` for call 9.

Call 3 returns a list, but it sits under one skill and is authorized by `GetSkill`. `ListSkills` belongs to `GET /v1/skills`. The equivalent agent route, `GET /v1/agents/{id}/versions`, likewise takes `GetAgent` and not `ListAgents`.

Calls 4 and 7 share `UpdateSkill`, which covers adding and removing a version. `CreateSkill` (`POST /v1/skills`) and `DeleteSkill` (`DELETE /v1/skills/{id}`) act on whole skills, so the script needs neither.

Calls 5 and 6 have a common path prefix and separate actions: `CountTokens` and `CreateInference`. `CreateBatchInference` is unnecessary because the script never calls `POST /v1/messages/batches`.

Eight actions therefore cover the nine calls: `GetModel`, `CreateFile`, `ListFiles`, `DeleteFile`, `GetSkill`, `UpdateSkill`, `CountTokens` and `CreateInference`. If the script authenticates with an API key (bearer token) instead of AWS SigV4, grant `CallWithBearerToken` alongside them.